**What a calculator task needs on its desktop**

For a request like "Open the calculator and compute 17 * 23," the environment needs a calculator, and other applications can stay uninstalled. It should hold no credentials and no host mounts, run with minimal privileges, and be a container or VM dedicated to that one session. The code calling the Claude API runs elsewhere. Together these make up desktop isolation, the first safety step for a driver built on the beta computer toolset in the Python or TypeScript SDK, to be done before using any machine that isn't throwaway.